**We'd like to serve the Zoom Probe SDK's runtime files from our own servers instead of the default location. How would we configure that, and what happens if we don't?**

Two optional keys cover this in the probe-sdk skill reference of the partner-built Zoom plugin (GitHub repository anthropics/knowledge-work-plugins). `PROBE_JS_URL` overrides the URL for the probe runtime JS, and `PROBE_WASM_URL` overrides the URL for the probe runtime WASM (WebAssembly) loader. Each value points to a file hosted by your app or infrastructure. If you leave a key empty, the defaults are used. Both keys are app-level conventions rather than SDK requirements, and the reference advises keeping these URLs aligned with the package version to avoid a JS/WASM mismatch.